**What exactly is "Claude Platform on AWS"? My team keeps mentioning it.**

Claude Platform on AWS is access to the Claude Developer Platform that Anthropic operates and that you reach through AWS infrastructure. Three parts of the arrangement come from AWS. Requests are authenticated with SigV4, the AWS request-signing scheme. Access control is handled through AWS IAM. Billing goes through AWS Marketplace. The service itself is run by Anthropic, which sets it apart from Amazon Bedrock, where AWS runs the service as a partner. For a team that already manages permissions in IAM and wants its Claude usage billed through AWS Marketplace, this is the route that keeps those AWS pieces while Anthropic operates the API.